**Worked example: a read-only reviewer role on Claude Enterprise**

An Owner of a Claude Enterprise organization wants a custom role, "Reviewer," for colleagues who need to look at spending and data settings but should change nothing. The colleagues have their role set to "Custom" and belong to a group assigned to Reviewer.

On the Permissions tab of the role editor, each admin area takes "No access," "Can view," or "Can manage." The Owner sets Billing and Privacy to "Can view" and sets the other areas to "No access," which keeps them out of the reviewers' organization settings.

*What Billing at View provides.* Reviewers can open both the Billing page and the Usage page (spend limits, credits, extra usage). They see plan details, seat counts, invoices, billing addresses, and usage spend. Changing seats, updating payment methods, editing billing addresses, and configuring spend limits and extra usage belong to Manage.

*What Privacy at View provides.* The Data and privacy page shows data retention settings, export configuration, sharing settings, geolocation settings, the US-only inference setting, and encryption-key status. Running a data export is a Manage action.

Reviewers get the same pages and settings a manager of each area gets, with every control disabled or read-only. "Can view" is meant for this kind of audience: finance auditors, compliance reviewers, security teams, or anyone who only needs to see the configuration.

The Owner then asks whether reviewers could see invoices but not usage spend. They cannot, because an area is granted whole at View or at Manage, with no per-page or per-setting control. "Can manage" would add write access on top of everything View shows.